**Q: We use `computer_20250124` with Claude Haiku 4.5 and want to try Claude Opus 5.6. Just change the model name?**

No, upgrade the tool first. Claude Opus 5.6 accepts the `computer_toolset_20260801` toolset but not your version of the computer use tool.

Your current setup is fine where it is: an integration on either beta version, `computer_20250124` or `computer_20251124`, works without changes on the models listed for that version, and Claude Haiku 4.5 is listed for `computer_20250124`. The upgrade becomes necessary before you switch to a model that takes the toolset but not your version.

Make the migration changes together. They cover the beta header, the `tools` entry, zoom, dispatching and batching calls, `toolset_name` on results, `repeat` on `key`, screenshot resizing, unsupported options and the fine-grained streaming header.